**Assembling the stronger parallel tool use prompt, piece by piece**

Claude 4 and later models accept two levels of system prompt encouragement for parallel tool use, the Claude API behavior in which one response contains several tool calls. The light level is a single sentence: "For maximum efficiency, whenever you need to perform multiple independent operations, invoke all relevant tools simultaneously rather than sequentially." The heavier level, recommended if the default isn't sufficient, is a tagged block that can be built in four steps.

1. **Open the tag and state the rule.** After `<use_parallel_tool_calls>`, write the general instruction about independent operations, followed by a sentence that makes parallel calls the priority.
2. **Add a file example.** Three files to read become three calls made together.
3. **Add a command example.** Read-only commands such as `ls` or `list_dir` are always to run in parallel.
4. **Set the tie-breaker and close the tag.** The last sentence tells Claude which way to lean.

The finished block for the system prompt:

```text
<use_parallel_tool_calls>
For maximum efficiency, whenever you perform multiple independent operations, invoke all relevant tools simultaneously rather than sequentially. Prioritize calling tools in parallel whenever possible. For example, when reading 3 files, run 3 tool calls in parallel to read all 3 files into context at the same time. When running multiple read-only commands like `ls` or `list_dir`, always run all of the commands in parallel. Err on the side of maximizing parallel tool calls rather than running too many tools sequentially.
</use_parallel_tool_calls>
```

The first sentence differs slightly from the light version: it says "whenever you perform" where the short prompt says "whenever you need to perform". Both versions limit the rule to operations that are independent of each other.